A customer-support bot for a phone-repair chain trims chat history to a fixed token allowance, alerts when reported consumption passes a threshold, and caps reply length. After a switch from Claude Haiku 4.5 to Claude Haiku 5.5, all three misbehave: less history fits, alerts fire more often, and some replies stop early.

One cause can link the three symptoms. The same text counts as more tokens on Claude Haiku 5.5, approximately 30 percent more depending on content. In Messages API code, that has three effects:

- `usage` fields and token counting results come out higher for unchanged text, which trips the alerts.
- A given number of tokens holds less text, so the history allowance covers fewer messages.
- A `max_tokens` limit tuned for Claude Haiku 4.5 might cut off equivalent output.

The team should revisit each value, using counts taken with `model` set to `claude-haiku-5-5`.